**How do I stop Terraform from touching the wrong Anthropic organization?**

*I work with credentials for more than one organization, and I'm nervous that one day I'll run an apply while signed in to the wrong one. Any guardrail?*

Set `organization_id` in the provider block. In the Anthropic Terraform provider (beta), that argument pins the configuration to a single organization:

```hcl
variable "organization_id" {
  type = string
}

provider "anthropic" {
  organization_id = var.organization_id
}
```

With the pin in place, every plan verifies that the credentials in use belong to that organization. When they don't, the plan refuses to proceed. You can supply the value from your shell with `export TF_VAR_organization_id="<organization ID>"`, replacing the placeholder with your own ID.